**I ran the Graph PATCH to set a Claude Office add-in extension attribute and it printed nothing at all. I'm guessing no output means it worked?**

That guess is correct. Success is silent: the Microsoft Graph PATCH returns 204 with an empty body. You can confirm the value straight away, because Graph reads are immediately consistent with the write and there is no lag. Select the attribute with a GET, filling in the user principal name and the key:

```bash
az rest --method GET --uri "https://graph.microsoft.com/v1.0/users/<upn>?\$select=extension_c2995f3111e74882b7a7ef9def0a0266_<key>"
```

This check shows what Graph has stored. The add-in itself reads the value from the user's ID token, where it can take up to an hour to appear.